**Steering tool use through the prompt instead of forcing it (Claude API)**

A weather assistant should call its forecast tool whenever someone asks about tomorrow, and its developer also wants thinking blocks in the responses. Forcing the call works against the second goal, because the response then starts with the call. An instruction such as "Call the forecast tool for any question about upcoming weather" does the steering instead. The matching request setting is `tool_choice` with the value `auto`, in place of `any` or a named tool.